A help desk technician, Arjun, gets a question from a scheduler whose friend at another company has browser sessions with Claude saved to history. The scheduler's own panel is the classic one. Their organization is on an Enterprise plan and has the HIPAA configuration applied to Claude Code (local mode) and Cowork (local mode).

That configuration is the reason. In Claude in Chrome, the extension that lets Claude read, click and navigate websites, the side panel can run as a Claude Cowork session on Enterprise plans once the organization enables it, and the first step is enabling Cowork in the cloud. With the HIPAA configuration applied to Claude Code (local mode) and Cowork (local mode), Cowork in the cloud isn't available. Arjun can tell the scheduler that users in their organization keep the classic side panel instead of the Cowork side panel.